Mei runs a translation service whose agent sends long jobs off to keep working behind the scenes. She wants a "jobs in progress" list in her admin panel, but the result she gets back has no answer text, token totals or duration, and her panel shows blanks.

That result is the background variant of `AgentOutput`, the type that the TypeScript Agent SDK's `Agent` tool returns for a subagent. With `status: "async_launched"`, it carries `agentId`, `description`, `prompt` and `outputFile`. Its optional fields are `isAsync`, `resolvedModel`, `modelsUsed` and `canReadOutputFile`. Fields such as `content` and `usage` belong to the `"completed"` variant only.

```typescript
import type { AgentOutput } from "@anthropic-ai/claude-agent-sdk/sdk-tools";

function jobRow(out: AgentOutput) {
  if (out.status !== "async_launched") return;
  return {
    id: out.agentId,
    label: out.description,
    file: out.outputFile,
  };
}
```

Here `resolvedModel` names the model in use at backgrounding; that behavior and `modelsUsed` require Claude Code v2.1.212 or later.